**The `anthropic-workspace-id` header in List Review Notices on AWS**

`anthropic-workspace-id` is the header that identifies the workspace in the Claude Platform on AWS curl command for List Review Notices, the beta endpoint (`GET /v1/compliance/review/notices`) that lists Anthropic's compliance review notices. Its value comes from the environment variable `ANTHROPIC_AWS_WORKSPACE_ID`:

```bash
-H "anthropic-workspace-id: $ANTHROPIC_AWS_WORKSPACE_ID"
```

Of the endpoint's three example commands, only the AWS one includes this header; the `api.anthropic.com` and Google Cloud (Anthropic managed) commands do not.